**Worked example: why did an organization webhook endpoint stop receiving events?**

An administrator notices that a receiver no longer gets deliveries and inspects the organization's webhook endpoints through the Claude API. The feature is in beta, so the `anthropic-beta` header is required; `anthropic-version` is optional here.

```bash
curl https://api.anthropic.com/v1/organizations/webhooks \
    -H 'anthropic-version: 2026-10-21' \
    -H 'anthropic-beta: webhooks-2026-10-07' \
    -H "Authorization: Bearer $ANTHROPIC_API_KEY"
```

**Find the endpoint.** Each `BetaOrganizationWebhookEndpoint` has an `id`, a short label in `name` and notes in `description`, but those last two are empty strings when none were given. The administrator therefore matches on `url`, the HTTPS address that deliveries go to. Suppose the matching object includes:

```json
{
  "name": "",
  "state": "disabled",
  "disabled_reason": "",
  "enabled_events": ["external_key.failed"]
}
```

**Read `state`.** Its two values are `"enabled"` and `"disabled"`, and it reports whether deliveries are sent. This endpoint is disabled, which explains the silence.

**Read `disabled_reason`.** Anthropic fills this in when it disables an endpoint automatically. The string stays empty for an enabled endpoint and for one that you disabled yourself. A disabled state with an empty reason therefore points to the organization's own action. The RFC 3339 timestamp in `updated_at` shows when the endpoint last changed, and `created_at` shows when it was made.

**Read `enabled_events`.** This array names the event types delivered to the endpoint, out of seven possible types. Only `external_key.failed` is present, so even while enabled this endpoint would not be sent `external_key.recovered` or `external_storage.failed`.